**Inference geo setting: not offered on Amazon Bedrock**

The inference geo setting is unavailable in Claude Managed Agents on Amazon Bedrock, which is in beta. Its job passes to the prefix of the model ID. Every new agent there needs an inference profile ID as its `model`, for example `us.anthropic.claude-sonnet-5-5` in a US region, and the prefix of that ID (such as `us.`, `eu.` or `global.`) determines where the model runs. A new agent also needs an IAM role, which you name in the required `execution_identity` field.